**Q: Plain doubling doesn't suit my setup. What other reconnect timing does the Zoom plugin suggest for RTMS bots?**

Three alternatives come with the RTMS (Real-Time Media Streams) bot example in the Zoom plugin, from Anthropic's knowledge-work-plugins repository. Capped exponential backoff still doubles but never waits more than 30 seconds. Linear backoff multiplies the base delay by the attempt number. Jittered backoff adds a random 0–1000 ms to the exponential delay to avoid a thundering herd, meaning many clients reconnecting at the same moment. Pick one:

```javascript
// Capped
const delay = Math.min(
    config.reconnect_base_delay_ms * Math.pow(2, reconnectionAttempt - 1),
    30000  // Cap at 30s
);

// Linear
const delay = config.reconnect_base_delay_ms * reconnectionAttempt;

// Jittered
const baseDelay = config.reconnect_base_delay_ms * Math.pow(2, reconnectionAttempt - 1);
const jitter = Math.random() * 1000;  // Random 0-1000ms
const delay = baseDelay + jitter;
```